# Worked example: reviewing a returned contract with Claude for Word

Priya negotiates supplier agreements and has a Team plan, one of the four plans (Pro, Max, Team, and Enterprise) on which the Claude for Word add-in is generally available. A supplier has sent back a services agreement in Microsoft Word with its own revisions, and her colleague has left comments on several clauses.

**Step 1: understand the markup.** The supplier's revisions are counterparty redlines. Priya asks Claude for Word to summarize them, and it also flags the revisions worth pushing back on.

**Step 2: check a specific term.** She asks, "What's the liability cap and is it mutual?" The answer includes clickable section citations, and she follows one to read the clause herself.

**Step 3: gather related provisions.** Priya wants everything in the agreement that touches liability. She relies on the add-in's semantic navigation, which locates each provision related to a theme and is not limited to keyword search.

**Step 4: edit under review.** Before asking for changes, she enters tracked changes mode. Her prompt is, "Rewrite section 4.2 to cap damages at 12 months of fees, and make it mutual." The rewrite arrives as a revision, as every Claude edit does in this mode. She opens Word's native review pane, where she can accept the revision or reject it.

**Step 5: clear the comments.** She has Claude work through her colleague's comment threads. For each one, it edits the text that the comment is anchored to and posts a reply describing the change.

Claude for Word recognizes common contract structures, but Priya still verifies the output against her requirements and her firm's standard positions.